ShipHero MCP is a plugin listed in the Claude marketplace on claude.com. It connects Claude to a user's ShipHero account so that the user can manage ShipHero operations from within Claude. The listing describes two kinds of use: checking warehouse activity and taking action in the account. Its one-line summary reads "Manage your ShipHero operations from Claude."